**Kristy Crabtree on the lesson from Burkina Faso**

Kristy Crabtree, global lead of technology for programs at the International Rescue Committee (IRC), summed up the IRC's pilot of Claude-built health dashboards in Anthropic's customer story. "The lesson from Burkina Faso is not simply that AI can make analysis faster," she said. In her view, the lesson is that AI, when paired with local expertise and appropriate safeguards, can help teams turn existing information into earlier action, which strengthens how programs respond to the needs of the people and communities they serve.